Scripts placed in the `scripts/` directory of an Agent Skills skill are executable code that agents run, and three qualities are recommended for them. First, each script should either be self-contained or clearly document its dependencies. Second, it should include helpful error messages. Third, it should handle edge cases gracefully. The directory itself is optional, and these guidelines apply to the code that an author chooses to put in it.